Tunde is moving a command that he runs by hand into an automated job for his mobile app's repository. His command carries several flags, and he cannot find a separate setting in the job for each one.

In the Claude Code Base Action, a GitHub Action that runs Claude Code in a workflow, flags go in the `claude_args` input. Whatever it holds is passed directly to the Claude CLI, the command-line program, as additional arguments. A single flag fits on one line, as in `claude_args: '--allowedTools "Bash(git:*),Read,Glob,Grep"'`. Tunde also wants to limit the conversation turns, so he uses the multi-line form:

```yaml
- name: Run Claude Code with limited turns
  uses: anthropics/claude-code-base-action@beta
  with:
    prompt: "Your prompt here"
    claude_args: |
      --allowedTools "Bash(git:*),Read,Glob,Grep"
      --max-turns 5
    anthropic_api_key: ${{ secrets.ANTHROPIC_API_KEY }}
```

The input is optional and empty by default.